# Worked example: a long refactor with Claude Code on Amazon Bedrock

An engineer plans a long Claude Code session across a large codebase, connected through Amazon Bedrock with the `opus` alias. On Bedrock that alias resolves to Opus 5.6. She wants as much context as possible and less reasoning on routine edits.

**Context window.** Her task matches the purpose of extended context, the 1 million token window offered on supporting models for long sessions with large codebases. She considers adding a `[1m]` suffix and finds it unnecessary. Opus 4.7 and later run at 1M by default, as do Sonnet 5 and later, Haiku 5.5, and the Fable models. That default covers Amazon Bedrock as well as Google Cloud's Agent Platform, Microsoft Foundry, and Claude apps gateway sessions.

**Thinking.** Extended thinking is the reasoning Claude emits before it responds. She presses `Alt+T` on Linux to switch it off and sees `Thinking can't be turned off`. The `/config` row says the same. Opus 5.6 belongs to the set of models that cannot disable thinking: Opus 5.5 and later, Sonnet 5.5 and later, Haiku 5.5, and Fable.

**Would another model help?** Not reliably on this provider. On third-party providers such as Amazon Bedrock and Microsoft Foundry, a model with adaptive reasoning, which makes thinking optional step by step, may still think while thinking is off.

**Outcome.** Both findings point to the effort level. She stays on Opus 5.6 with its default 1M window, runs `/effort`, and picks a lower level.